# Troubleshooting the Claude Tag gateway sample

These notes cover the reference gateway in the GitHub repository anthropics/claude-tag-wif-gateway-sample, which validates Claude Tag identity tokens and maps them to principals through `config.yaml`.

**The gateway will not start after the issuer list changed.** It refuses to start on a malformed list. Each accepted issuer must be an https URL with no trailing slash.

**A token's issuer looks right but is refused.** The match is exact: the `iss` claim must equal a listed entry. Keys are also held per issuer, each set fetched from that issuer's own discovery document.

**The list contains `https://identity.anthropic.com/claude-tag`.** Claude Tag tokens once came from this issuer, but it has been retired and no longer has a published discovery document or signing keys. Delete it from `CLAUDE_TAG_ISSUERS` or `CLAUDE_TAG_ISSUER`, then restart the gateway. The retirement does not affect tokens from the current issuer.

**A new agent gets 403.** An unmapped agent is rejected on its first request. Because its token verified, the authorization log holds its full subject. Compare that subject with the Subject prefix in the **Connect a gateway** dialog of Claude Tag admin settings, and copy it into `config.yaml` only when it starts with the prefix, since the log can include other organizations' agents. Remove any earlier pin that fails the same comparison.

**A pinned agent stopped matching without warning.** Check whether its channel was deleted and recreated. An agent's identity is tied to its channel, so recreation, even under the same name, produces a new agent with a new subject. The first request from the recreated channel is logged as `unmapped_subject`. Read the subject there, confirm the prefix and update `config.yaml`. An organization mapping keeps working across recreation.